A command, hook or MCP server that Claude Code runs against Google Cloud relies on the developer's own Google Cloud credentials, where such credentials exist. This holds even after the developer has signed in to the organization's cloud provider from inside Claude Code. The reason is that commands, hooks and MCP servers are left out of in-app sign-in, the Google, Workforce Identity or Entra ID sign-in that an organization sets up in the Enterprise Admin Console.